A logistics company prototyped its shipment-summary tool on the Claude API with `claude-opus-4-8` and is moving it to Amazon Bedrock. The developer handling the move needs to know how the same model is named there.

For the Claude 4.6 generation and later, the Bedrock model ID puts `anthropic.` in front:

```text
anthropic.claude-{name}-{major}[-{minor}]
```

Claude Opus 4.8 becomes `anthropic.claude-opus-4-8`. Other IDs in this format are `anthropic.claude-sonnet-4-6`, `anthropic.claude-opus-4-7`, and, for major-version releases that have no minor segment, `anthropic.claude-sonnet-5` and `anthropic.claude-opus-5`. Claude Opus 4.6 differs, since its ID keeps a suffix: `anthropic.claude-opus-4-6-v1`.

If the tool calls the `bedrock-runtime` endpoint, it passes an inference profile ID, meaning this base ID with a prefix such as `global.` or `us.` added. The prefixes are listed per model, so the developer checks those for Claude Opus 4.8.